Priya owns a yoga studio and gets a note from a longtime member saying the back room was too cold on Sunday. It is not a bill, a new lead, a contract or a reply about an overdue invoice, and she wonders where a message like that ends up.

In Anthropic's Small Business plugin, the inbox-manager skill passes certain emails to other skills: vendor bills to `ap-processor`, inquiries from strangers to `speed-to-lead`, replies about overdue invoices to `invoice-chase`, and attached contracts to `contract-review`. Anything that matches none of these categories stays in inbox-manager and is triaged normally.

The member's note about the cold room therefore remains with inbox-manager and is sorted along with the rest of Priya's mail. Scheduling threads also stay in inbox-manager, which drafts the reply itself.